Admins and teams preparing to roll out Cowork can find practical guidance on getting started in a webinar from Anthropic. The same session shows use cases through live demos, with research synthesis, document creation and data extraction among the multi-step workflows on display. Anthropic titles this webinar "The Future of AI at Work: Introducing Cowork".